**Refused with the field, refused without it. How do I get out of this loop?**

*Attaching customer-owned storage to a workspace through the Claude Admin API, for Enterprise Frontier Safeguards. With `transcripts_storage` in the request my bucket is rejected. Without it I get `transcripts_storage_required`.*

You have two ways forward once the request without `transcripts_storage` returns `transcripts_storage_required`. One is to use a bucket that can receive Transcripts and Safety Cases. The other is to contact your Anthropic account team. Leaving the field out is only a fallback: it attaches `safeguards_storage` alone when Anthropic accepts the request, and this error means that Anthropic didn't accept it. Enterprise Frontier Safeguards is in beta, and these two remedies are the same for Amazon S3 and Google Cloud Storage buckets.